**ZDR eligibility of Claude Managed Agents**

Zero data retention (ZDR) does not cover Claude Managed Agents (beta), and session budgets share that status. One exception exists: self-hosted Managed Agents under Legacy ZDR. Sessions are stateful resources, and their transcripts persist until you delete them. The endpoints these data-handling terms apply to are `/v1/agents`, `/v1/sessions` and `/v1/environments`.